**Letting an AI application take actions through MCP**

Suppose an AI application needs to run a database query, call an API or operate on a file. A Model Context Protocol (MCP) server makes such actions available as executable functions that the application can invoke, and the client runs one by sending a `tools/call` request. These functions are the MCP server primitive known as tools, as distinct from resources (data sources) and prompts (templates).